`inferenceCredentialHelper` configures a credential helper for Claude Desktop on 3P (third-party) with Microsoft Foundry. A credential helper is an executable that prints the credential to stdout at runtime. It is meant for an organization that already has tooling that obtains a Microsoft Foundry credential. Per-user identity is not guaranteed with this approach, since it depends on what the helper obtains.